Which parts of key housekeeping can a chat command handle? An engineer at a bike-sharing operator wants teammates to type a message to look up a Claude API key, fix its label, change whether it is usable, or get a fresh one.

Three of those four requests fit the Admin API, Claude Platform's programmatic interface for managing an organization's members, workspaces, invites, and API keys. For API keys it works on existing ones only: it can read them, rename them, and change their status. It can't create a key. The "fresh key" command should therefore reply with a pointer to the Claude Console (https://platform.claude.com/), where new API keys are created.

For the other commands, the bot can authenticate with a Console Admin API key (starting with `sk-ant-admin...`), which only an organization member with the admin role can provision.